"Recommended offers" is the last part of the brief in the retail boutique example for the content-strategy skill, from Anthropic's Small Business plugin. It shows three offer types for the sample vintage shop. The bundle combines a jacket, tee and belt into a styled outfit at a 5–10% discount. The flash sale runs in mid-July, taking 15% off slower items to build July traffic. The free perk gives the first buyer a styling guide or a cleaning cloth at no charge.